**Token counting on Claude Platform on AWS**

*Need the curl call for count_tokens on Claude Platform on AWS. Host, auth, headers.*

Use the `aws-external-anthropic` host, AWS SigV4 signing and a workspace header:

```bash
curl https://aws-external-anthropic.$AWS_REGION.api.aws/v1/messages/count_tokens \
    -H 'Content-Type: application/json' \
    -H 'anthropic-version: 2026-10-21' \
    --aws-sigv4 "aws:amz:$AWS_REGION:aws-external-anthropic" \
    --user "$AWS_ACCESS_KEY_ID:$AWS_SECRET_ACCESS_KEY" \
    -H "x-amz-security-token: $AWS_SESSION_TOKEN" \
    -H "anthropic-workspace-id: $ANTHROPIC_AWS_WORKSPACE_ID" \
    -d '{"messages": [{"content": "Hello, world", "role": "user"}], "model": "claude-opus-5-5"}'
```

The signing name in `--aws-sigv4` is `aws-external-anthropic`, matching the host. AWS credentials go in `--user`, the session token goes in `x-amz-security-token`, and your workspace ID goes in `anthropic-workspace-id`. The path is `/v1/messages/count_tokens`, the version header is `anthropic-version: 2026-10-21`, and the model ID is the unprefixed `claude-opus-5-5`.